Bad actor mode of the breakdown-diagnosis skill, part of the Claude for Manufacturing plugin, calls the recurring theme from close-out notes its differentiated column, the one that makes its asset ranking more than a pivot table. The skill illustrates this with an example. A ranking that says "spindle motor, 412 minutes, 6 events" is a spreadsheet, while one that adds "four of six close-out notes mention coupling alignment" is a recommendation. The column is filled where the notes support a theme.